**Q: If settings turn Artifacts off while someone has a Claude Code session open, my understanding is that the running session is cut off too. Have I got that right?**

Yes, from Claude Code 2.1.327. The Artifact tool refuses calls once settings turn Artifacts off, and that includes sessions that are already running.

The release also changed the Artifact publish prompt, which stopped offering "don't ask again" in these situations:

- in subagents
- after a background task result
- after someone else's message
- after a compaction

If you see the publish prompt without that option in one of these cases, that is the intended 2.1.327 behavior.